**`actor` and other shared fields on platform activities**

`actor` is a field on platform activities in the Claude Compliance API feed, `GET /v1/compliance/activities`, including `platform_agent_updated`, `platform_api_key_created` and `platform_billing_upgraded_to_prepaid`. Its value is an APIActor, a UserActor, an UnauthenticatedUserActor or one of 9 more actor types. These activities also share four optional fields: `id`, `created_at`, `organization_id` and `organization_uuid`. Agent and agent-session activities, such as `platform_agent_updated` and `platform_agent_session_updated`, add an optional top-level `workspace_id`.